**Reading the Claude API feature eligibility values**

Anthropic offers three data handling arrangements for the Claude API: legacy zero data retention (Legacy ZDR), Enterprise Frontier Safeguards ZDR (EFS ZDR, in beta), and HIPAA readiness. The feature eligibility tables rate API features against these arrangements with one of three values.

**Yes** marks a feature as fully eligible. One condition attaches to Legacy ZDR: for a Covered Model (a model such as Claude Opus 5.6 that requires 30-day retention by default), "Yes" holds only if the organization qualifies to use that model under Legacy ZDR.

**Yes (qualified)** means that prompts and Claude's outputs are not stored, but the feature briefly keeps a bounded technical artifact that it needs in order to work. The Details column names the artifact.

**No** marks a feature as ineligible. It describes coverage, and it makes no promise that the API rejects the request. Unless the Details column says otherwise, a feature rated "No" under Legacy ZDR or EFS ZDR can't be assumed blocked, and whatever data it handles leaves the arrangement and follows the feature's own documented retention policy. Batch processing at `/v1/messages/batches` is an example with both a policy and a stated exception: it has 29-day retention, and under EFS ZDR the Batch API refuses new batches for some organizations. For HIPAA readiness, an enabled organization must keep protected health information (PHI) out of any feature rated "No", again without counting on an API block.

The EFS ZDR ratings have a narrower scope. They cover `api.anthropic.com` only, and they apply once the organization's EFS setup takes effect. "Not stored" in this context means not stored by Anthropic, since Sealed Safety Data goes to the customer's own storage.